To offer a set of plugins to Claude Code users as a marketplace, a maintainer has to record what the marketplace is called, who owns it, and which plugins belong to it, with a single entry per plugin. Claude Code reads all of that from one definition file, `marketplace.json`, which the maintainer saves inside a `.claude-plugin/` directory.